**Research brief first, simulator second**

The research brief is Claude's analysis of the strongest arguments against a person's debate position. It is better to ask for the brief before jumping into the practice tool, the interactive simulator that Claude builds. A suitable instruction is: "Show me the research brief first, then create the simulator." This order leaves time to understand the strongest opposing arguments before defending the position.